Zero out of 9 against 3 out of 3 was the contrast found by a raw-API probe on a current top-tier Claude model. The figures count how often the full prompt prefix was billed again as a conversation continued. None of the same-effort continuations caused it, and every effort switch did. The action responsible is changing the top-level effort partway through a conversation on the Messages API, which can invalidate all or part of the prompt cache.